**How-to: get less thinking from Claude Opus 5.6 when it can't be turned off**

Developers who want cheaper responses from Claude Opus 5.6, a model for long-running agentic coding and knowledge work, sometimes try `thinking: {"type": "disabled"}`. That request returns a 400 error at every effort level, because adaptive thinking is always on for this model. Leave out the `thinking` field (`Thinking` in C# and Go) and use effort, the main control for how much the model thinks and what a request costs.

**1. Set a level in the Messages API.** In Python, pass `effort` inside `output_config`:

```python
client = anthropic.Anthropic()

response = client.messages.create(
    model="claude-opus-5-6",
    max_tokens=4096,
    messages=[{"role": "user", "content": "Summarize the trade-offs of caching."}],
    output_config={"effort": "medium"},
)
```

Omitting the value selects the model's default, with behavior identical to passing that default. For Claude Opus 5.6 the default is `medium`, and the advice is to state it explicitly.

**2. Test downward.** The model supports all five levels. Try `low` on your own tasks and keep it where quality holds. Higher levels belong where the gain in quality is worth the cost.

**3. Adjust inside a conversation.** Per-message effort uses a per-message `output_config` to change the level mid-conversation without losing the prompt cache. Claude Opus 5.6 has it, as do Claude Fable 5.2 and Claude Mythos 5.2, on supported platforms only.

**4. Check your platform.** The effort parameter itself is stable on the Claude API, Amazon Bedrock, Amazon Bedrock (bedrock-runtime), Claude Platform on AWS, Microsoft Foundry, and Claude Models on Google Cloud in both its Anthropic managed and Google managed versions. It is eligible for zero data retention (ZDR), subject to restrictions on Covered Models. Platform support for per-message effort should be confirmed separately.